On her second week as a sales coordinator, Amara watches colleagues ask Claude for help in the regional sales channel. She tries it herself, tagging Claude with a request to summarize a long thread. What comes back is a message about access, with no summary. She rewords the request twice and considers whether she has broken something.

Her colleagues are using Claude Tag, the way of working with Claude inside a team's channels and threads. Some organizations limit Claude Tag to certain roles, so it can be installed in the workspace and work for coworkers while a particular person still lacks access. When tagging Claude Tag returns an access message, the step to take is to ask the admin. Amara should tell her admin that she tagged it, received the access message, and would like to use it.